The `audit-support` skill of Anthropic's finance plugin names three quantitative factors for deciding whether an account is significant in SOX 404 scoping. The first is an account balance that exceeds the materiality threshold, which the skill describes as typically 3-5% of a key benchmark. The second is high transaction volume, which increases the risk of error. The third is that the account is subject to significant estimates or judgment.